Four chained steps made up one test on real worksite data: find recent high-risk trenching detections, write a toolbox talk for crews, save a draft email to site leads, and reserve the following morning on the calendar for review before sending. Claude completed all of them, drawing on video, events, telemetry and policy documents. The test was run by Presien, a construction and mining safety company, and is reported in Anthropic's case study, which gives no model version.